On-call engineers use an incident-triage tool that asks Claude Fable 5.2 to write out a diagnosis from logs. The answers are good, but people watch the text arrive while an outage continues. The developer has considered swapping in another model just to shorten the wait.

Fast mode addresses this while keeping the model. For Claude Fable 5.2 (`claude-fable-5-2`) and Claude Mythos 5.2 (`claude-mythos-5-2`), it delivers up to 2.5x faster output at premium pricing. It launched for both models on November 9, 2026, and a request asks for it with `speed: "fast"`.

For these two models, fast mode is offered in Messages API requests on the Claude API, Claude Models on Google Cloud (Anthropic managed), Claude Models on Google Cloud (Google managed) and Microsoft Foundry, where it comes as a separate deployment. The higher price suits the time-critical triage calls better than background jobs.